**I found `examples/claude.yml` in the `anthropics/claude-code-action` repo. Since it's in an examples folder, I figure it's only a sketch that I have to rewrite. Right?**

No, `examples/claude.yml` is a functioning workflow for the Claude Code GitHub Action. Copy it into your repository's `.github/workflows/` directory as is, and Claude answers whenever someone mentions `@claude` in an issue or pull request. Unmodified, it authenticates with the `ANTHROPIC_API_KEY` repository secret, which holds a Claude API key. One edit is needed if you added the `CLAUDE_CODE_OAUTH_TOKEN` secret for a Claude subscription instead. In that case, replace the workflow's `anthropic_api_key` line with:

```yaml
claude_code_oauth_token: ${{ secrets.CLAUDE_CODE_OAUTH_TOKEN }}
```